**Zero Data Retention (ZDR) for Claude Code**

Zero Data Retention, or ZDR, means that Anthropic doesn't store the prompts and model responses generated during Claude Code sessions after the response is returned. One exception applies: the data can be stored where that is needed to comply with law or to combat misuse. ZDR is available to qualified accounts on Claude for Enterprise.